**The /desktop command in Claude Code**

`/desktop` is a command run inside a Claude Code session that was started in the CLI (command-line interface). It brings the full context of that session into the Claude Code desktop app, so the work picks up there where it left off.

```
/desktop
```

Anthropic announced the command on February 20, 2026, among updates that let sessions move with the user.